Conversations about AI that reached beyond students to researchers, professors and staff were, by one participant's account, a result of being a Claude Campus Ambassador in Anthropic's program. The participant said the role meant helping more people on campus explore how Claude could support their work, "while also advancing awareness around safe, responsible AI." The ambassador who said this is Charles Zuo, from NYU.